`Tools` and `MaxIdle` are fields of `anthropic.SessionToolRunnerOptions`, the Go SDK struct that configures the session tool runner for Claude Managed Agents. The runner executes allowed custom tool calls and sends their results. `Tools` is a `[]anthropic.BetaTool` holding the custom tools it runs. `MaxIdle` is given a pointer to a duration, and a zero duration means that no idle timeout applies.

```go
anthropic.SessionToolRunnerOptions{
    Tools:   []anthropic.BetaTool{runTests},
    MaxIdle: anthropic.Ptr(time.Duration(0)), // no idle timeout
}
```